A board-game app has an agent that settles rules disputes from an official rulebook. Its developer needs the text that the agent reads to stay identical from the first question of a session to the last.

With Claude Managed Agents (beta) in a self-hosted sandbox, the rulebook lives in a memory store, which the worker on your host downloads as files under `/mnt/memory/`. Attaching it with `access: "read_only"` stops the `write` and `edit` tools and prevents uploads, but other routes to the local files stay open. Two further steps close them:

1. Disable the `bash` tool for that agent.
2. Give the agent no custom tools or MCP servers that write to the sandbox's filesystem.

Mounting a read-only volume at the store's path is no substitute, because the worker fails the work item if anything already exists at that path.